Three teammates at a fitness-coaching startup each launch bulk workout-plan jobs through Claude, and they track them by pasting IDs into a shared spreadsheet. The sheet is always missing a few, so one developer wants the real inventory.

Claude Platform can list Message Batches, the grouped submissions of API requests, directly. The Claude Ruby SDK does it with `client.messages.batches.list.auto_paging_each`, which iterates over the batches:

```ruby
client.messages.batches.list.auto_paging_each do |batch|
  puts batch.id
end
```

Any ID found this way works with the other batch calls. `client.messages.batches.retrieve(id).processing_status` shows whether a batch has reached `:ended` (a Symbol, so the string `"ended"` never matches), `client.messages.batches.results_streaming(id)` reads its results, and `client.messages.batches.cancel(id)` cancels it.